**A budget pause doesn't guarantee a stopped clock**

A budget pause in Claude Managed Agents (beta) keeps each dynamic workflow run open, but it might not halt the run's lifetime, which is 24 hours by default. A run left paused can therefore end with `timeout_error`. Sending `user.interrupt` during the pause ends none of the runs. It also brings no second `workflow_run.status_idle`, because the runs are paused already.